A drone-survey company stitches aerial photos into farm maps with a script that loads a whole flight, about 12 GB of pixels, into memory at once. An engineer wants an agent to run that script and needs to know what machine it would get.

Claude Managed Agents (beta) runs `cloud` environments as isolated Linux containers on Anthropic-managed infrastructure, with these specifications:

| Property | Value |
| --- | --- |
| Operating system | Ubuntu 24.04 LTS |
| Architecture | x86_64 (amd64) |
| Memory | Up to 8 GB |
| Disk space | Up to 10 GB |

A 12 GB load exceeds both limits, so the engineer has to rework the job into tiles whose working set fits in 8 GB and whose files fit in 10 GB. Any compiled helper should be built for x86_64 Linux. A self-hosted sandbox, which runs on the company's own infrastructure, is not described by this table.